No code is needed to reroute Claude Messages API requests once an organization's committed input or output tokens per minute run out. The API moves the overflow to standard tier, its default best-effort tier, on its own, and the `service_tier` field in the response's `usage` object shows which tier was assigned to each request. This is the automatic fallback of Priority Tier. It applies to organizations holding an existing commitment, as service tiers are legacy and Anthropic has ended sales of new commitments.